Long climate-data analyses in a university lab's notebook assistant occasionally stop early with `stop_reason: "pause_turn"`. The graduate student maintaining it reacts by throwing the response away and submitting the original question from scratch.

There is a proper way to resume on the Claude API. The assistant uses `code_execution`, a server tool, which means Anthropic runs it in a loop on its own infrastructure. That loop has an iteration limit, and `"pause_turn"` is what comes back instead of `"end_turn"` when the model is still working at the cap. To continue, the code keeps the paused response, adds it to the conversation after the original messages, and sends the whole conversation again. Including the paused response is what lets the model pick up where it left off.